**Q: A previous response had a `fallback` block. If I resend it after changing `model`, will it mismatch or end up in the prompt?**

Neither. The Claude beta Messages API accepts an echoed `fallback` block in `messages[].content`, does not render it into the prompt, and does not check it against the request's `fallbacks` chain or top-level `model`.

Its position does matter. The block marks where content from before a fallback hop ends and later content begins, so leave it where it was. If thinking runs sit on both sides, dropping it gets the request rejected, as does moving it into the middle of one thinking run. Also, certain blocks preceding the turn's final `fallback` block must be omitted on resend, with no `tool_result` for any omitted `tool_use`.